**My Claude Console login from a previous job was just an email. Now we're on Claude Platform on AWS, so where do I start?**

Start on the AWS side, because access to the Claude Console for Claude Platform on AWS is federated through AWS IAM. The permission that lets you in is `aws-external-anthropic:AssumeConsole`, so ask your AWS administrator for an IAM role that has it.

Assume that role, then open the Claude Platform on AWS page in the AWS Console. You'll choose which Claude Console role to enter with, **Admin** or **Developer**, and then click **Sign in**. That sends you on to the Claude Console at `platform.claude.com`.